To change one button label in a newsletter template, a marketing tool asks Claude to rewrite the whole HTML file and saves the reply over the original. The developer wants edits that touch only the intended text.

The `str_replace` command of the Claude API's text editor tool (`str_replace_based_edit_tool`) is made for precise edits: it swaps one specific string in a file for another. Its parameters are `command` (must be `str_replace`), `path` (the file to modify), `old_str` (the text being replaced) and `new_str` (the text that takes its place).

```json
{
  "command": "str_replace",
  "path": "templates/weekly.html",
  "old_str": "    <a class=\"btn\">Read more</a>",
  "new_str": "    <a class=\"btn\">See this week's picks</a>"
}
```

`old_str` has to match the file exactly, whitespace and indentation included, so the four leading spaces above must really be in the template. The marketing tool performs the replacement and returns the result to Claude.